A developer looking for Swift code that joins a Zoom Video SDK session on iOS can find a worked pattern in the file `skills/video-sdk/ios/examples/session-join-pattern.md`. Its title is "iOS Session Join Pattern", and it belongs to the `video-sdk` skill of a Claude plugin meant for planning, building and debugging integrations with Zoom. That plugin is the Zoom plugin, published in Anthropic's `anthropics/knowledge-work-plugins` GitHub repository under the folder `partner-built/zoom-plugin`.